**Getting a summary of a PDF attached to an email**

A PDF that arrived as an email attachment can be summarized by Claude as long as the file is no larger than 12 MB, a limit that applies to each attachment. The chat needs the code execution and file creation setting on, and an organization's settings can block attachment reading. This ability comes with Claude's Gmail connector.